# Handover note: maintaining our pinned agents

Welcome to the project. We run several agents on Claude Managed Agents, and all of them have a geography pin. Here is what to know before you edit them.

**What the pin looks like.** Every agent keeps its model requests in one geography through `inference_geo`, nested in the `model` object:

```json
{"id": "claude-opus-5-6", "effort": "high", "inference_geo": "us"}
```

The value has to be permitted by our workspace's `allowed_inference_geos` list. That is verified three times over: when an agent is saved, when a session is created from it, and on each turn a session serves. A successful save therefore does not guarantee later sessions.

**Adding an agent to the multiagent roster.** Our research coordinator has a roster of member agents. Geographies cannot be mixed there. The coordinator and every member must share one `inference_geo` value, or none of them may have a pin. Since ours use `"us"`, a new member needs `"us"` too. An agent with `"global"` does not fit, and neither does one with the field unset.

**Overriding `model` for a single session.** Our standalone summarizer agent is sometimes started with a per-session `model` override. The override takes the place of the agent's whole `model` object. Both `effort` and `inference_geo` are applied when they appear inside it, so repeat whichever you want to keep. To retain both, include `"effort": "high"` and `"inference_geo": "us"` again, as in the object above. Drop `effort` and the session falls to the model's default effort level. Drop `inference_geo` and that session has no pin.